`max_retries` is the client option that sets how many times a Claude API SDK repeats a failed request. Left alone, it allows up to two retries, so a request gets three attempts in total. The spelling depends on the language: TypeScript and PHP use `maxRetries`, Java uses `.maxRetries()`, C# uses `MaxRetries`, Go uses `option.WithMaxRetries()`, and Rust uses `.max_retries()`. Passing `0` disables retrying.